**`suppress_notification` on spend limit approvals**

`suppress_notification` is an optional boolean body parameter of the Claude API's Approve Spend Limit Increase Request endpoint, `POST /v1/organizations/spend_limit_increase_requests/{spend_limit_increase_request_id}/approve`. It controls the email that follows an approval. Anthropic emails the requester, meaning the member who asked for the higher limit, unless this parameter is set.

```json
{
  "amount": "50000",
  "suppress_notification": true
}
```